**Worked example: removing a Helm install of a Claude Enterprise MCP tunnel that isn't named `mcp-tunnel`**

The standard Helm removal commands for a Claude Enterprise MCP tunnel assume `values.yaml` and the name `mcp-tunnel`. Suppose an install of the tunnel stack was named `tunnel-east`. That name replaces `mcp-tunnel` in all of its steps and commands, including those on linked pages, and the operator works in that install's own cluster context and directory.

An Owner has already removed the tunnel's connectors, so the operator stops the stack:

```bash
kubectl -n tunnel-east scale deployment/tunnel-east --replicas=0
kubectl -n tunnel-east wait --for=delete pod --timeout=330s \
  -l app.kubernetes.io/instance=tunnel-east,app.kubernetes.io/component=gateway &&
  helm uninstall tunnel-east -n tunnel-east
```

The uninstall runs only if the gateway pods disappear within 330 seconds. After a timeout, the operator would run `kubectl -n tunnel-east get pods` and look for a stuck pod before trying again.

Once the Owner has revoked the tokens and archived the tunnel, `kubectl -n tunnel-east get secrets` shows what to delete. This install has three relevant Secrets: `tunnel-east` (the certificate authority and server certificate that setup stored), `tunnel-connect` (connect token) and `tunnel-setup` (setup token). An install with its own CA or server certificate would also have `tunnel-ca` or `tunnel-tls`. The listing matters because replacing a connect token or your own CA changes the Secret's name.

```bash
kubectl -n tunnel-east delete secret tunnel-east tunnel-connect tunnel-setup
kubectl -n tunnel-east get pods,secrets
```

The second command should return nothing from this install; the only exception is renewal pods that stay on Argo CD. Here, pods from a failed setup Job show up, so the operator clears the Job and its objects:

```bash
kubectl delete job,sa,role,rolebinding,netpol -n tunnel-east \
  --field-selector metadata.name=tunnel-east-setup
```